**Which field takes the dated tool string?**

*Beginner here, using the Python SDK. I want Claude to fetch at most five pages, and I put `web_fetch_20250910` in `name`. Is that correct?*

Move it. The versioned identifier belongs in `type`, and `name` is plain `web_fetch`. Adding `"max_uses": 5` to the same entry limits the turn to five fetches:

```python
client = anthropic.Anthropic()

response = client.messages.create(
    model="claude-opus-5-6",
    max_tokens=4096,
    messages=[
        {
            "role": "user",
            "content": "What does https://example.com/article argue?",
        }
    ],
    tools=[{"type": "web_fetch_20250910", "name": "web_fetch", "max_uses": 5}],
)
print(response)
```

Failed fetches count toward the five. If you resume a turn with a resumption token (Resumable Messages, in beta), the five apply to each request, so the turn can exceed them.